Extra free text can be added to the end of the system prompt for @Claude, the agent that replies when tagged in a connected chat surface, by placing that text in an identity profile (a named policy bundle that can be reused). The `config-guide` skill of the `claude-tag-troubleshoot` plugin, in the GitHub repository `anthropics/claude-tag-plugins`, calls this optional part of a profile the instructions addendum.